**The `content.type == "tool_use"` check (Python SDK)**

`content.type == "tool_use"` is the test that picks tool calls out of a Messages API response when implementing the Claude API text editor tool. Every block that passes goes to `handle_editor_tool`, a function the developer writes to run the requested command. Its return value becomes the `content` of a `tool_result`, and the block's `id` becomes `tool_use_id`.

```python
for content in response.content:
    if content.type == "tool_use":
        result = handle_editor_tool(content)

        tool_result = {
            "type": "tool_result",
            "tool_use_id": content.id,
            "content": result,
        }
```

The application then returns `tool_result` to Claude.